**Q: Will I lose my history when we switch to the merged chat and Cowork in Claude Enterprise? I have months of conversations, plus some Cowork sessions that I ran on my laptop.**

Your old chats and Cowork sessions carry over when your Claude Enterprise organization moves to unified Claude, the single experience that replaces the choice between chat and Cowork. Projects come along too. The one exception applies to those laptop sessions: any session that you ran locally stays on the computer where it ran. If you want to find one of them after the switch, look on that laptop rather than on another device.